**`-copy_extensions` is not used for MCP tunnel certificates**

`-copy_extensions` is an option available only in OpenSSL 3.0 and later, so the manual install of MCP tunnels on Claude Platform (research preview) avoids it. The signing command reads the server certificate's extensions from a file through `-extfile data/tls.ext`, which also works on OpenSSL 1.1.x. The manual flow requires `openssl` 1.1.1 or later.

```bash
openssl x509 -req -in /tmp/server.csr \
  -CA data/ca.crt -CAkey data/ca.key -CAcreateserial \
  -out data/tls.crt -days 90 \
  -extfile data/tls.ext
```